A Claude for Education plan account is governed by the agreement between Anthropic and the user's university. That agreement sets the terms for using the account. Users who want to know its details should contact their Claude for Education administrator, since the parties to the agreement are Anthropic and the institution.